Which component creates the account when someone adds a connector in Claude and selects **Continue with Claude**? It is the same one that handles the connector's login. It signs the person in with Claude and sets up the account, and the person lands back in Claude with the connector connected. In signing in with Claude (beta), that component is the connector's authorization server.